A junior associate at an advisory firm can see only some households in the firm's client database. When his manager suggests linking an AI assistant, he asks whether it would see more than he does, and what happens to the data afterward.

Anthropic addresses both points for Claude for Financial Advisors, its plugin for advisory practices. Claude only reaches the systems the user connects, and it uses the access the user already has in them. The associate's limited view carries over, and systems he leaves unconnected are out of reach. Each platform stays the system of record for its own data, meaning it remains the authoritative home for that data.

The training policy depends on the plan. On Team and Enterprise plans, Anthropic does not train its models on customer data by default.